# Worked example: a worktree session in Claude Desktop from start to archive

Priya uses the Code tab of Claude Desktop on a Git repository and wants a bug fix made in a Git worktree, an isolated copy of her project.

**Preparing.** Her app reads a gitignored `.env` file, so she first creates a `.worktreeinclude` file in the project root to have such files included in new worktrees.

**Starting.** She is on the current layout and enables **Worktree** in the row under the prompt box. The earlier layout would show a **worktree** checkbox beside the branch name, above the prompt box. With a third-party provider and an uncentered prompt box, if the row shows the project folder control without **Worktree**, she would click that control to find it.

**Protecting the session.** Under **Settings > Code** (or **Settings > Claude Code**), she has two settings on. **Auto-archive sessions after PR merge or close** archives a session once its pull request merges or closes. **Archive inactive sessions** does so after the number of idle days she picked, and it covers SSH sessions too. Desktop usually waits while Claude is still working, and cloud sessions never archive themselves. Because she will be away, she opens the session's sidebar menu and selects **Pin**, which keeps both settings from archiving it.

**Finishing.** Archiving can lose work in a worktree, so she commits her changes and copies her edited `.env` to a folder outside the worktree; ignored files don't count as changes, and Desktop can delete the worktree. She then hovers over the session in the sidebar, opens its menu, and selects **Archive**. The session moves to her archived sessions.